**Production is pinned to `claude-opus-4-7`. Is that too old for threshold compaction, and which other 4-series models qualify?**

It is not too old. Threshold compaction, the beta feature (header `compact-2026-01-12`) that has the API summarize older context automatically at a token threshold, supports five Claude 4-series models:

- `claude-opus-4-8`
- `claude-opus-4-7`
- `claude-opus-4-6`
- `claude-sonnet-4-6`
- `claude-haiku-4-5-20251001`

That covers three Opus versions, one Sonnet and one Haiku, and the Haiku entry is listed with its date suffix. You can stay on `claude-opus-4-7` and enable the feature on the Messages API by adding the `compact_20260112` strategy to `context_management.edits` along with the beta header.